An upgrade ticket lands on the desk of a developer whose agent maintains bus-timetable software on Claude Fable 5. The team may go to Claude Fable 5.1 or Claude Fable 5.2, and he must list what to review for each.

Prompting Claude Fable 5.1, which also serves Claude Mythos 5.1, describes differences from Claude Fable 5: effort levels, finishing long tasks, user-facing progress updates, passing thinking blocks back unchanged, tool-call batching in agent loops, search triggering at low effort, formatting and writing density.

Prompting Claude Fable 5.2, which also serves Claude Mythos 5.2, describes differences from earlier models. Its topics include approvals, code ownership, subagent delegation, caution that builds up, final reports, and prompts and harnesses designed for earlier models. That last topic fits his case, since both his prompt and the code around the agent were built for Claude Fable 5.